Mei-Ling works in operations and checks client prep documents against the firm's platforms. For one fund, the platform reports distributions of zero; for another it reports nothing about distributions at all. A search on a third platform finds no holdings for the client. She wants to know how Claude should treat these cases.

Two data-handling rules in the alts-brief skill, part of Anthropic's Claude for Financial Advisors plugin, apply. The first is "A zero is not the same as 'not reported'", so the first fund's zero and the second fund's missing figure are different things. The second is "An empty result is an answer, not a gap to fill", which covers the search that found nothing. Both sit beside the skill's ban on fabricated figures: missing data is marked "not available" or "— pending [source]", never guessed.